**Quick one: syntax for making a single tool stricter than the rest of its toolset?**

Add that tool to the toolset's `configs` array. In Claude Managed Agents (beta), `default_config` holds the permission policy for the whole toolset, for example `always_allow` or `auto`, and a `configs` entry overrides it for the named tool. Pass the result as `tools` when creating the agent. With the Python SDK:

```python
agent = client.beta.agents.create(
    name="Coding Assistant",
    model="claude-opus-5-6",
    tools=[
        {
            "type": "agent_toolset_20260401",
            "default_config": {"permission_policy": {"type": "always_allow"}},
            "configs": [
                {"name": "bash", "permission_policy": {"type": "always_ask"}},
            ],
        },
    ],
)
```

Every bash command now waits for confirmation. An `mcp_toolset` accepts the same overrides, with `name` set to the tool name its MCP server reports.